To give a deck a shared style while multiple slides are being built at once, Anthropic's PowerPoint add-in uses the first slide it creates as the guide that the remaining slides follow. Anthropic announced this ability to handle several slides simultaneously on December 16, 2026, as part of the improved deck building in Claude for PowerPoint.